**Worked example: building the batch results request for Google Cloud (Anthropic managed)**

Suppose a team runs Claude through Google Cloud (Anthropic managed) and wants the output of a Message Batch, a group of requests handled by the Message Batches API. The endpoint streams that output as a `.jsonl` file. The request can be assembled in three parts.

**The URL.** Start with the host `claude.googleapis.com`. Add the project, the location `global` and the workspace, then `/invoke`. After that comes the ordinary API path, `/v1/messages/batches/$MESSAGE_BATCH_ID/results`. Since project and workspace are already in the path, this example sends no `anthropic-workspace-id` header, which is how the Claude Platform on AWS example names its workspace.

**The credential.** Running `gcloud auth application-default print-access-token` produces the token. Wrapping the command in `$(...)` inserts its output after `Bearer` in the `Authorization` header at the moment curl runs.

**The version header.** Send `anthropic-version: 2026-10-21`.

Put together, the command is:

```bash
curl https://claude.googleapis.com/v1/projects/$ANTHROPIC_GOOGLE_CLOUD_PROJECT/locations/global/workspaces/$ANTHROPIC_GOOGLE_CLOUD_WORKSPACE_ID/invoke/v1/messages/batches/$MESSAGE_BATCH_ID/results \
    -H 'anthropic-version: 2026-10-21' \
    -H "Authorization: Bearer $(gcloud auth application-default print-access-token)"
```

Three variables need values before it runs: `ANTHROPIC_GOOGLE_CLOUD_PROJECT`, `ANTHROPIC_GOOGLE_CLOUD_WORKSPACE_ID` and `MESSAGE_BATCH_ID`. The segment `v1` occurs twice in the URL, once before `projects` and once after `invoke`.

Each line of the response holds the result of one request. The team matches lines to requests by `custom_id`, because the order of results is not guaranteed to follow the order of requests.